Angel Wang, Partnerships Lead at Solve Intelligence, described the accuracy bar for AI in patent law in Anthropic's case study of the company. "Patent work is not an area where 80% or even 90% is good enough," Wang said. "It has to be legally accurate, otherwise trust erodes." Solve Intelligence builds AI for every stage of a patent's life and uses Claude in its product.